A product manager who wants to know how a feature really works can put the question to Claude Code directly: `I am a PM. walk me through what happens when a user clicks Export to PDF, from the UI down to the result`. Anyone facing a file they don't understand can ask Claude Code what it does and how data flows through it, with the answer written as an HTML page containing a diagram and opened in the browser. These two patterns are named "Ask the codebase a product question" and "Explain unfamiliar code" in the prompt library.